A "resource not found in tenant" failure appears when an Azure workload, on its way to the Claude API, asks Microsoft Entra ID for a token whose audience the tenant doesn't contain. The Entra token endpoint reports it as `AADSTS500011`, while managed identity endpoints report `AADSTS50001`. The fix is to create a single app registration, together with its service principal, that stands for the Claude API audience and that all of the tenant's workloads share. In Workload Identity Federation setup, this step is called registering the token audience.